In a desktop app built on the Claude Agent SDK for Python, a user types `/clear`, yet the sidebar still shows the old exchange because the app never learns that the transcript was discarded. The developer, Ines, has considered watching user input for that exact text.

Version 0.2.137 gave her a proper signal. The SDK began surfacing the CLI's `conversation_reset` frame as a `ConversationResetMessage` dataclass, so applications can detect when `/clear` or any other transcript-discarding flow resets the conversation mid-session. It has three fields: `new_conversation_id`, `uuid` and `session_id`.

```python
if isinstance(msg, ConversationResetMessage):
    clear_sidebar(msg.new_conversation_id)  # app's own function
```

One caution applies when upgrading: the new class widened the `Message` union, so any code that matches message types exhaustively with `assert_never` needs a branch for it.